A data engineer wants to recompute the dollar figures in a wallet reconciliation by hand, to confirm where each one came from.

The tres-asset-balance-validation skill, in the TRES Finance plugin for Claude Code, compares TRES Finance amounts with DeBank amounts and values both with one price taken from the DeBank token. That way equal amounts produce a $0 difference. DeFi position tokens follow the same formula, applied to the aggregated TRES amount (the sum of a position's entries for the same token symbol):

```python
# For regular tokens:
price = debank_token['price']  # single source
tres_fiat = tres_amount * price
debank_fiat = debank_amount * price
delta_fiat = abs(tres_amount - debank_amount) * price

# For position tokens — same principle:
price = debank_asset_token['price']
tres_fiat = tres_aggregated_amount * price
debank_fiat = debank_amount * price
delta_fiat = abs(tres_aggregated_amount - debank_amount) * price
```

Here `delta_fiat` is the USD value of the gap in token amounts.